Harness design, grader design and metrics hygiene are three of the check groups in an eval health audit for a Claude API application. Harness design asks whether the scaffolding of the eval is right. Grader design asks whether the scoring is right. Metrics hygiene asks whether cost and latency are measured correctly. The audit's other two groups deal with the cases themselves and with whether the eval has enough signal for the decision.